A marketing lead likes that the Claude side panel appears by itself when she opens the team's pitch deck, but an agency partner who received the deck sees nothing. The mechanism is `Office.AutoShowTaskpaneWithDocument`, an add-in setting that Claude for M365 can write into an Excel, PowerPoint, or Word document. It asks Office to open the Claude task pane when the document opens.

The setting is a request that Office honors under limits set by Microsoft. Automatic opening is supported only for add-ins that are centrally deployed or sideloaded, and only for people who already have that add-in. The value travels inside the deck, but a partner who does not have the add-in will not get the pane.